**Q: Since the quality register in the claude-for-manufacturing plugin only holds summaries and no full reports, I figured it's fine to show outside the company. Am I wrong?**

The premise is right, but the conclusion is mistaken. A quality register row carries references, never documents. It holds the reference to the nonconformance report (NCR) and a one-line summary, and it never holds the NCR itself, the 8D investigation report, or anything from a redacted customer pack. The row does, however, carry customer names and notification deadlines, in its `customers` and `escape_clock` fields. Those contents are why the quality register record contract treats the register as internal.